On ordinary forms, a kitchen showroom's agent running Claude Opus 5.5 targets buttons by handles such as `ref_3`. Inside a manufacturer's drag-and-drop room planner, the logs change character: pictures of the page, then clicks at pixel positions. The developer suspects a bug in her browser code.

This is expected in the browser use tool (`browser_toolset_20260801`). Element references, the handles that identify items in a page's structure, are best-effort. Highly dynamic pages might not expose stable ones; typical cases are canvas-rendered interfaces, virtualized lists and pages that re-render on scroll. There, Claude Opus 5.5, like the tool's other supported models, falls back to screenshots and coordinate clicks.

She should make sure her code handles `screenshot` calls and clicks at viewport coordinates as reliably as it handles references. The budget should allow for those images too, because returned screenshots are billed as image input.